"The response could not be completed to match the schema" is the phrase a marina's slip-reservation developer finds in a log, attached to a 400 from Amazon Bedrock. The service asks a model later than Claude 5.5 for JSON through structured outputs, and its handler was written for the Claude API, where this rare failure arrives as a 200 with `stop_reason: "schema_enforcement_failed"`.

Bedrock reports it as an error. A request returns a 400, and for JSON outputs the message says "the response could not be completed to match the schema." A streamed request ends with an error, and that error might not give the reason. The recovery logic therefore belongs in the error path as well: recognize that message on the 400, and allow for streams that fail without stating why.